The finance lead at a small manufacturer remembers a planning conversation in early March and wants whatever summary and documents came out of it. He knows the subject and the rough dates, but not the meeting's identifier.

For this case, the `zoom-mcp` skill in the partner-built Zoom plugin for Claude (Anthropic's knowledge-work-plugins repository) lays out a search-then-retrieve workflow on Zoom's hosted MCP server, which exposes meeting tools to AI agents:

```text
search_meetings
  q: "Q4 planning discussion"
  from: "2026-03-01"
  to: "2026-03-06"
→ choose a returned meeting
→ get_meeting_assets  meetingId: "MEETING_ID_OR_UUID"
```

First comes `search_meetings`, with the query in `q` and the date range in `from` and `to`. One of the returned meetings is then chosen, and its ID or UUID goes into `meetingId`. The order matters because `get_meeting_assets` requires `meetingId`, which the finance lead does not have until the search returns a meeting.